Hannah, a release manager at a fintech startup, once merged a "fix" that silenced one failure and broke three other things. Now that her team is considering machine-written patches, she wants explicit conditions for accepting one.

In the `pr_review_crew` recipe from Claude Cookbooks, built with the Claude Agent SDK, fixes are checked by code, not by an agent. Each bug arrives with a proving test, which is the failing test a fresh session wrote to demonstrate it. A patcher agent then writes a fix, and the fix stands only if all four of these conditions hold:

- Its proving test passes.
- No other test breaks.
- No protected file changed.
- The patch changes something.

The second condition addresses the situation Hannah remembers. Missing any one of the four is enough for the fix not to stand, so an empty patch fails too.